# How Claude Tag settings are layered in Slack

Claude Tag settings decide whether Claude is on in Slack and how it behaves there, including its instructions and its model. The Claude Tag API changes them programmatically, so an administrator can fit Claude to each team without editing every channel in claude.ai. The API is in beta, is open only to Claude Enterprise organizations, and uses the beta header `experimental-claude-tag-2026-10-21`.

Settings come from three levels. An organization owner sets the organization's Slack defaults in claude.ai. A Slack workspace can store settings of its own, and so can an individual channel. By default, a channel inherits from its workspace and from the organization's defaults. When those inherited values are the right ones for a channel, the correct action is to leave the setting alone.

A value changed on a workspace takes effect in each of its channels that has not set its own. Instructions work differently. A channel's instructions are added to the workspace's instructions, so both sets apply in that channel.

Returning to inheritance takes an explicit step. Omitting a setting from an update request keeps whatever value is stored, and only `null` removes it. In the Python SDK, `null` is written `None`:

```python
import anthropic

client = anthropic.Anthropic()

channel = client.beta.organization.claude_tag.slack_channels.update(
    "slch_011CZkZmRt4vNq8sHbYw2KdX",
    settings={"instructions": None},
)

print(channel.settings.instructions)
```

The first argument is the channel's ID in the Claude Tag API, which begins with `slch_`. After this call the response has no instructions, and the inherited instructions are the only ones that apply. Workspaces follow the same rule: setting a workspace value to `null` makes the workspace inherit it again.